**Q: I lose so much time hunting through old emails to remember where things stand with a client. Can the Bonsai plugin for Claude help with that?**

That is the job of the plugin's CRM feature, where CRM means customer relationship management. With Bonsai connected to Claude, you can add contacts and companies, keep notes, and see each client's emails, meetings, documents and invoices. Bonsai's listing in the Claude marketplace describes the result as "Everything about a client in one place, without digging through your inbox." To create a record, Bonsai suggests trying a request like "Add Alex Rivera at Acme as a contact."